**Q: I run sales at a mid-sized company. Has Anthropic written anything about bringing Claude to a whole sales team, not just a few reps?**

Yes. On September 15, 2026, Anthropic published "Building an AI-native revenue organization," a guide written for revenue leaders who want to roll out Claude across a sales organization. It is listed under the product Claude Cowork. Three of the main things it covers are the setup decisions a team makes before a pilot, a rollout plan in three phases (set up, pilot, scale), and a framework for measuring ROI, meaning return on investment. Anthropic says it put the guide together to help revenue teams get the most out of AI.